A nightly job at a news-digest startup deletes Azure resources that look unused, and the developer assumes that if it removes the key tied to their Claude workspace she can swap in a fresh one. On Claude Platform she can't. Attaching a customer-managed encryption key (CMEK) to a workspace can't be undone: the key can't be removed from that workspace, and it can't be replaced with another. If the Azure Key Vault key is deleted, Anthropic can't recover the data it protects.

So before she clicks **Save** and **Confirm** on the Data retention page of the Claude Console, she confirms that she has picked the right workspace and the right key, and she excludes that key from the cleanup job. The vault must also have purge protection on, which can't be turned off again.